New optional request fields can show up in the Claude API without any change to the version an application sends, and responses can gain extra values in the same way. Neither is a breach of compatibility. The inputs an application already sends and the outputs it already reads remain available for as long as it stays on that version, and a caller who sticks to what the API reference documents can generally expect things to keep working. These rules make up Anthropic's versioning policy, which applies per `anthropic-version` value.